`upstream` is one of the checks in the readiness answer of a self-hosted Claude Managed Agents server. When readiness answers `not_ready`, look through the answer for the check whose state is `failed`. If it's `upstream`, the Claude API rejected the Claude API key. Correct `ANTHROPIC_API_KEY` in the Docker Compose stack's `.env` file, run `unset ANTHROPIC_API_KEY` if the shell also sets it, and then run this in the Compose terminal:

```bash
docker compose up -d
```